One task can call for a spreadsheet, a presentation and your own uploaded instructions at once, and the Claude Messages API handles that in a single request. Each Agent Skill involved, whether Anthropic pre-built such as `xlsx` and `pptx` or custom, gets its own entry with `type`, `skill_id` and an optional `version`. Skills run through code execution, so that tool is listed too. The entries all go in `container.skills`, as this Python SDK call shows.

```python
client = anthropic.Anthropic()

skills = [
    {"type": "custom", "skill_id": "skill_01AbCdEfGhIjKlMnOpQrStUv", "version": "latest"},
    {"type": "anthropic", "skill_id": "pptx", "version": "latest"},
    {"type": "anthropic", "skill_id": "xlsx", "version": "latest"},
]

response = client.messages.create(
    model="claude-opus-5-6",
    max_tokens=4096,
    container={"skills": skills},
    messages=[{"role": "user", "content": "Tabulate quarterly costs and present the results"}],
    tools=[{"type": "code_execution_20250825", "name": "code_execution"}],
)
```